A freelance translator pays for Claude Max on the web and keeps her books in her local currency, but the subscription arrives in a different one each month. She has been converting every invoice by hand in a spreadsheet and wants the charge itself to change.

Changing the currency of a Claude Pro, Max, or Ultra subscription purchased on the web takes three steps, in this order:

1. Mark the plan to cancel at the end of the current term.
2. Wait until that term has ended.
3. Purchase a new Pro, Max, or Ultra plan.

The wait is required, so the old term must finish before she buys again. Her new plan will use the same currency, or currency options, that new subscribers in her region get. Invoices already issued can't be edited or reissued, so her past ones stay as they are.